**My quote came out 30 cents off the answer key in desk_agent. That still passes, right? And what about the other task types?**

Right, provided the verdict is also correct. The desk_agent eval from the Claude Cookbooks latency cookbook accepts a quote when it has the right verdict and an amount within 50 cents. The other two jobs have their own requirements. A letter must use the right template, carry the right "Pay After Acceptance" entry for the loss state, and reproduce the template's approved wording with the figures from the decision filled in. A pre-screen must list exactly the prior claims that count and give the right score.